**Why Claude Code may be running a model you didn't pick**

A Claude Code session sometimes answers with a model other than the one you chose. If your organization manages models, an admin may have blocked your choice or set an organization default that takes precedence over your saved model. If the chosen model couldn't be reached because it was unavailable, or a safety classifier flagged a request, Claude Code may have moved to a fallback model. Outside cases like these, the session uses the model you set, and with no model set it uses your account's default.